# The Hybrid Approach in the pdf skill's form-filling guide

The pdf skill in Anthropic's anthropics/skills GitHub repository includes a guide, `skills/pdf/FORMS.md`, that instructs Claude on filling out PDF forms. When a PDF has no fillable form fields, Claude has to work out where each entry belongs on the page and record those positions as bounding boxes in a file called fields.json.

Two basic methods supply the positions. Approach A relies on structure extraction, whose results are stored in form_structure.json in PDF coordinates. Approach B estimates positions visually from page images and sharpens them through zoom refinement, which means cropping a region around a rough estimate and examining the crop for exact pixels.

A third method, titled "Hybrid Approach: Structure + Visual", covers the case in which structure extraction works for most fields but misses some elements. Circular checkboxes and unusual form controls are the examples the guide gives. Claude keeps Approach A for every field detected in form_structure.json, converts the PDF to images so that the missing fields can be analyzed visually, and applies Approach B's zoom refinement to those missing fields.

The two sets of measurements are then in different units and have to be combined. Fields from structure extraction already use `pdf_width` and `pdf_height`. Visually estimated fields must be converted from image coordinates to PDF coordinates:

```
pdf_x = image_x * (pdf_width / image_width)
pdf_y = image_y * (pdf_height / image_height)
```

After conversion, fields.json has to use a single coordinate system. Every field, however it was located, is written in PDF coordinates with `pdf_width`/`pdf_height`.